# State trace: the early-removal path for an MCP tunnel certificate option change

Normally, a Claude Enterprise MCP tunnel gets a new certificate option in two phases: a second install with that option is added, and the first install is removed afterwards. This trace follows the exception on a Docker Compose tunnel, where the first install leaves ahead of time.

At the start, install A (the one being replaced) and its added host H use certificate authority CA-1. Install B uses the tunnel's second CA, CA-2. The new install, C, needs CA-3.

All three conditions for early removal hold. CA-3 isn't on the tunnel yet, another install uses the second CA, and only an added host shares A's CA. Had any one been false, A would have stayed until C passed its test.

| Action | Running afterwards |
|---|---|
| Remove added host H | A, B |
| Remove A, using A's own name and directory | B |
| Set up C with the new option | B, C |
| C passes the tool call test | B, C |
| Add H back, with C as its first host | B, C, H |

During A's removal, an Owner revokes CA-1, because nothing else uses it by then. That condition applies to early and normal removal alike, since revoking a CA in use makes requests fail.

C goes through the Docker Compose setup from start to end, as another install of an existing tunnel. A Helm install would take the full Helm setup, with a replica count that keeps the tunnel within three tunnel clients (pods and hosts).

H returns only if C has passed the setup page's tool call test. A host removed earlier to respect the three-client total comes back under the same rule, also from C.